A basic call to `/v1/organizations/cost_report`, the Cost API within Claude Platform's legacy Usage and Cost API, sets a time range with `starting_at` and `ending_at` and lists its groupings with `group_by[]`. It sends the `anthropic-version` header and puts an Admin API key in `x-api-key`. The endpoint serves Claude Console organizations, and keys scoped to a single workspace don't work with it.

```bash
curl "https://api.anthropic.com/v1/organizations/cost_report?\
starting_at=2025-01-01T00:00:00Z&\
ending_at=2025-01-31T00:00:00Z&\
group_by[]=workspace_id&\
group_by[]=description" \
  -H "anthropic-version: 2026-10-21" \
  -H "x-api-key: $ANTHROPIC_ADMIN_KEY"
```